Claude Desktop has gained a new setting, and Yusuf, the IT administrator at a design agency, wants to roll it out by policy this week. His policies are served by a Claude apps gateway that is older than the setting, and the next gateway upgrade is weeks away.

He does not have to wait, provided the gateway has the change from Claude Code 2.1.295 (October 8, 2026). The gateway bundles a Claude Desktop schema, its description of the settings it knows. That release changed the gateway to start with a warning and still serve a `desktop` policy key that the bundled schema doesn't know, so new Claude Desktop settings need no gateway upgrade.

Yusuf adds the new key to the `desktop` policy and starts the gateway. A warning about the unknown key is expected, and the key is served anyway.